**`auto` tool choice as the replacement for `any` and `tool`**

`auto` is the `tool_choice` value to use on Claude Fable 5.2 in place of the forced values `any` and `tool`, which Claude Opus 5 accepts and Claude Fable 5.2 rejects with a 400 error. Pair `auto` with an explicit instruction and with tools marked `strict: true`, or switch to JSON outputs. One exception applies: organizations with customer-managed encryption keys have neither strict tool use nor JSON outputs on Claude Fable 5.2. They keep `auto` and the instruction, and validate the tool input in code.